A platform engineer runs a Java service that calls Claude through Amazon Bedrock. Her network team wants the traffic to use an address inside the company's virtual private cloud (VPC), but the client keeps calling the public regional hostname, so she has been rewriting URLs in a small proxy.

The Anthropic Java SDK can be pointed at that address directly. Version 3.13.0 (2026-11-23) added support for a custom base URL on the Bedrock client. Before that release, `BedrockBackend` always sent requests to `https://bedrock-runtime.<region>.amazonaws.com`. She can set the address, such as a VPC interface endpoint, on the builder:

```java
BedrockBackend.builder().baseUrl(...)
```

The alternative is the `ANTHROPIC_BEDROCK_BASE_URL` environment variable, used together with `fromEnv()`. Changing the address leaves signing as it was: requests are still signed for the configured region, so the region setting still matters.